**Profile: the four MCP working groups that Ola Hungerford co-leads**

Some people lead more than one Model Context Protocol (MCP) working group. Ola Hungerford is a lead of four: Filesystems, Inspector V2, Interceptors, and Skills Over MCP.

In Filesystems, Hungerford's fellow leads are Sambhav Kothari and Daniel Temesgen. The group's aim is to bring MCP Resources into line with general filesystem semantics, and its Discord channel is `#filesystems-wg`.

Inspector V2 has Cliff Hall and Bob Dickinson as its other two leads. It focuses on a new web-based MCP inspector whose core is shared across Web, CLI, and TUI. The channel for this work is `#inspector-v2-wg`.

Interceptors has the longest list of leads among the active groups, with Sambhav Kothari, Peder Holdgaard Pedersen, Kurt Degiorgio, and Uk-Jae Jeong alongside Hungerford. Its focus is a standard way for context operations to be intercepted, validated, and transformed. Unlike the other three groups here, Interceptors does not yet have a Discord channel listed.

Skills Over MCP is led by Hungerford, Peter Alexander, and Sambhav Kothari. The discovery, distribution, and consumption of agent skills through MCP make up its subject, and it uses the channel `#skills-over-mcp-wg`.

Sambhav Kothari shares the lead with Hungerford in three of these four groups: Filesystems, Interceptors, and Skills Over MCP. Inspector V2 is the one group of the four in which Kothari is not a lead.